Picture a software vendor on Claude Platform where each customer, without exception, brings its own key and its own bucket. After accepting the terms and confirming access, this vendor neither connects a bucket of its own nor creates the workspace in this part of the setup. Those two tasks are steps 3 and 4 of preparing to offer Enterprise Frontier Safeguards (EFS), and they're skipped precisely when all customers hold the key and bucket themselves.